**Worked example: a financial summary slide in the Box Agent**

Anthropic's case study on Box describes how the Box Agent, which creates documents through Anthropic's Skills API, handles a request for a financial summary.

1. A user asks for a slide that summarizes a company's financial position.
2. The agent searches the user's Box folders and finds the previous quarterly report and recent monthly updates. Box routes work across Claude models by difficulty, and this stage of interpreting the request, searching for source files and assembling context is typically done by Sonnet.
3. The relevant figures are pulled out and turned into a formatted draft slide. File generation often goes to the more capable Opus model. The draft arrives with the initial work done, ready for the team to add insights.
4. The user asks for the same output as a spreadsheet. The agent reuses what it already found.

Step 4 reflects a general property of the agent: one conversation can return the same material as a slide, a spreadsheet or a written brief. The formats it creates are PowerPoint, Excel, Word and PDF, and Box needed no separate code-execution environment to offer them.

The pre-built skills matter for both slides and spreadsheets. The agent analyzes a spreadsheet through its full structure instead of only the text extracted by RAG (retrieval-augmented generation). Slide generation, the case study notes, depends on judgment that is hard to specify. Darryl Sladden, Staff Product Manager for AI at Box, said "PowerPoint files have a lot of taste," and added: "It's really the designer's mind that I always find is most valuable, that it's actually been trained in."